A small company runs its invoice-summarizing service on a shared VM beside cron jobs and a metrics collector. The developer removed the token file, has the service fetch its identity in memory, and assumes nothing else on the machine can now impersonate it.

The assumption overlooks the socket. With Workload Identity Federation and Idira Secure Workload Access (SWA), a token provider function fetches the JWT-SVID, a short-lived JWT carrying the workload's SPIFFE ID, from the SWA Agent socket. Any process able to fetch that workload's JWT-SVID can call the Claude API as the workload, because the JWT-SVID is what gets exchanged for an Anthropic access token.

So restrict which processes can reach the socket. On VMs and bare metal it is `unix:///run/swa-agent/api.sock`. In Kubernetes it is `unix:///tmp/swa-agent/public/api.sock`, exposed to the application container by a `hostPath` mount of `/tmp/swa-agent/public`.